*Long refactoring sessions here, and I'd love the automatic summary to hang on to exact identifiers. Can I tell Claude what matters?*

Yes: pass a string as `instructions` (`Instructions` in the C# and Go SDKs) on the threshold compaction edit. This is a Claude Messages API beta, enabled with `compact-2026-01-12`.

```python
context_management={
    "edits": [
        {
            "type": "compact_20260112",
            "instructions": "Focus on preserving code snippets, variable names, and technical decisions.",
        }
    ]
}
```

The default prompt is replaced entirely, and nothing from it carries over. On Claude Opus 5.6 and Claude Sonnet 5.6, restate its confidentiality guidance in your text: leave out values that the system prompt or system messages say not to reveal, keep the rule protecting each value, and allow what the user shared. Confidential values may still appear, so keep summaries away from end users.